Thousands of customer reviews at a camping-gear retailer get tagged in one big overnight job. Submitting works, but the morning script can neither check progress nor fetch the tags, since its role was given permission only to submit.

On Claude Platform on AWS, a message batch round trip needs two IAM actions from the `aws-external-anthropic` namespace. `CreateBatchInference` authorizes `POST /v1/messages/batches`. `GetBatchInference` authorizes both `GET /v1/messages/batches/{id}`, which returns batch metadata, and `GET /v1/messages/batches/{id}/results`, which downloads the output. Adding `GetBatchInference` fixes both failing steps at once.

That pairing has a side effect: metadata and result download cannot be granted apart. Any policy with a `Get*` wildcard lets its principal download batch results, and the `Get*` wildcards in the managed policies `AnthropicReadOnlyAccess`, `AnthropicInferenceAccess` and `AnthropicLimitedAccess` include this action.